**Choosing 60 or 1 when fusing rankings**

Sixty is the typical value for the constant that gets added to each rank when merging search results by Reciprocal Rank Fusion (RRF), and 1 is an alternative that works well for clearer results. Claude Academy's "Claude with Amazon Bedrock" course uses 1 in its hand-worked example of hybrid RAG (retrieval-augmented generation) search, with terms such as 1.0/(1+2). That constant is named `k` in the formula `RRF_score(d) = Σ(1 / (k + rank_i(d)))`, in which `rank_i(d)` is document `d`'s rank in the i-th system.